**What's the class I instantiate for Claude Platform on AWS in each language, and what does it take care of for me?**

The client SDK ships a platform-specific client, currently in beta. Its name differs by language:

| Language | Client |
| --- | --- |
| Python | `AnthropicAWS` |
| TypeScript | `AnthropicAws` |
| C# | `AnthropicAwsClient` |
| Go | `anthropicaws.NewClient()` |
| Java | `AwsBackend` |
| PHP | `Anthropic\Aws\Client` |
| Ruby | `Anthropic::AWSClient` |
| Rust | `aws::Client` |

Watch the capitalization, since Python has `AWS` and TypeScript has `Aws`. Whichever you use, it handles three jobs: signing requests with AWS SigV4, constructing the base URL from your region, and setting the `anthropic-workspace-id` header that identifies the workspace a request targets.